**My transcripts are already landing in S3 through a session store. How do I pick an old conversation back up with the Claude Agent SDK for Python?**

Pass two options together on `ClaudeAgentOptions`: `session_store`, set to the store that holds the transcript, and `resume`, set to the ID of the earlier session. In this example, `store` is an `S3SessionStore` built from your own copy of the SDK's S3 reference adapter:

```python
async for message in query(
    prompt="Continue where we left off",
    options=ClaudeAgentOptions(
        session_store=store,
        resume="previous-session-id",
    ),
):
    ...
```

Replace `"previous-session-id"` with the real ID of the session you want to continue. Both `query` and `ClaudeAgentOptions` are imported from `claude_agent_sdk`.